A researcher typed his lab's configuration server address into Claude Desktop's Settings himself. After an update, the app asks him to allow a Bedrock endpoint that the server delivers. His colleague, whose laptop is managed by IT, saw no such question.

Both experiences are expected in a third-party (3P) deployment. Claude Desktop v1.30096.1 (2026-08-13) began asking users who entered the bootstrap server URL themselves, in Settings or in a local config file, to allow a server-delivered `inferenceBedrockBaseUrl` or `inferenceVertexBaseUrl` before it takes effect. They are asked once, with the same prompt that `inferenceGatewayBaseUrl` already showed.

Managed deployments saw no change. Those are the ones where device management sets the bootstrap URL, or where `trustBootstrapDelivery: true` is set, which accounts for the colleague's laptop. The researcher allows the endpoint once so that it takes effect.